"Checkout had a lot of failures" tells an engineering manager nothing she can weigh against last month. She wants to know how many, over what period, and where the count came from. The "Quantify" rule in the handoff report template of the `oncall-handoff` skill, which belongs to the claude-tag-oncall plugin for Claude Tag, asks for exactly that. A qualitative word gives way to the figure and its window, and the figure is linked to where it came from. The template's incident block shows the shape in its impact line:

```
Impact: <number> <unit> over <window> (<% of what>); who noticed first.
```

Its sample weekly digest entry for checkout-api reads "1 incident (SEV2, 42 min, ~2.7k failed checkouts, fixed by rollback `<link>`)". A team that defines its own template uses that one instead.